A homeowner in a dispute with her builder has accumulated several chats and a pile of documents about it, mixed in with unrelated material on a car sale. She wants everything on the building dispute kept together.

The case-organization skill in the AI Lawyer plugin for Claude is built for this. It organizes work in AI Lawyer into cases, a case being the container for one matter. The skill does four things: it creates a case for a matter, moves chats and documents into it, sets standing instructions, and reports what a case holds.

In practice she would ask Claude to create a case for the building dispute, then to move the relevant chats and documents into it. She could set standing instructions for that case, and later ask what it contains.